# Checklist: stepping away from a Claude Desktop SSH session

Use this list before you leave a task running in an SSH session, where Claude Code works on a remote machine that Claude Desktop reaches over SSH.

**Know what the task can survive**
- [ ] A closed laptop, a lost network connection, or quitting Desktop: the task can keep running remotely.
- [ ] Archiving or deleting the session while Desktop is connected: the task stops.
- [ ] A restart of the remote machine: the task stops.
- [ ] A remote machine that ends your processes when the SSH connection closes: the task stops.

**Check a Linux remote machine**
- [ ] Ask its administrator if `KillUserProcesses`, a systemd-logind setting, is `yes` and covers your user.
- [ ] If it does, request an exemption for your user.

**Set up access from a phone or browser**

Remote Control is the feature that lets you continue a session from those devices. Follow this order:
- [ ] Check the Remote Control requirements.
- [ ] Send the session's first message in Desktop.
- [ ] Connect the session to Remote Control.
- [ ] For a long or overnight task, keep Desktop running, signed in, and connected to the remote machine.

**Confirm who is signed in**
- [ ] The session itself is signed in by Desktop with your Claude account, so it needs no Claude Code sign-in on the remote machine.
- [ ] Running `claude remote-control` yourself in a shell on that machine, or using a hook or script that runs `claude`, requires signing in there. The remote machine keeps that sign-in until you log out on it.